**State decoding in the Anthropic Terraform provider's REVIEW.md**

REVIEW.md of the Anthropic Terraform provider explains why schema changes endanger existing state. Terraform keeps every value the old provider returned in the state file and hands it to the new provider on the next plan, decoded against the new schema. If an attribute is retyped or reshaped without a schema `Version` bump and a `StateUpgrader`, the code that migrates old state, the decode can fail for every existing resource or yield something else. A `Version` raised without an upgrader from every earlier version fails the decode outright, and an upgrader that drops or reinterprets a value corrupts state quietly.